Brand-specific translation rules can be enforced by swapping words through find-and-replace matching, or they can be handed to the model that does the translating. The second approach places merchant-defined rules straight into Claude's prompt context at the moment a translation runs. That is how the glossary system works in Reversia, a Shopify translation platform, and Anthropic's case study describes this glossary as the core of the product.